**`signature`: the fingerprint behind the prefix check**

Each thinking block from a Claude model with preserved thinking, such as Claude Sonnet 5.5, carries a `signature` that records a fingerprint of the block's prefix. The prefix is everything the reasoning was about: `system`, `tools`, and every earlier message. When the block is sent back, the prefix check compares the content now ahead of it with that fingerprint. The comparison is made block by block, each against the record from the moment Claude produced it. The previous request you sent is never the baseline.